**MCP `roots/list` and additional working directories in Claude Code**

`roots/list` in MCP began including the session's additional working directories with Claude Code 2.1.203, dated July 7, 2026. The release paired this with `notifications/roots/list_changed`, which Claude Code sends when the set of directories changes. The first lists the directories and the second signals that the list is different.